Retrieving information from Cube inside Claude involves ten tools. Names referring to financial figures and model structure are `get_financial_slice_of_data`, `get_drilldown_data`, `get_chart_of_accounts` and `get_dimension_children`. Dashboards and planning tables appear in `get_dashboard`, `get_widget_settings_schema`, `get_planning_table_data` and `get_planning_table_schema_options`. The remaining pair is `get_formula_syntax` and `get_change_history`. This set is the retrieval group of the Cube MCP server, as shown on the Cube Software page of the Claude marketplace.